A router that alternates between the 5.5 versions of Haiku and Sonnet keeps reasoning on only one leg of the trip. Going from Claude Haiku 5.5 to Claude Sonnet 5.5, the earlier `thinking` blocks are read and used. Going from Claude Sonnet 5.5 to Claude Haiku 5.5, the Sonnet blocks are dropped for that request, because Claude Haiku 5.5 doesn't read them. The Claude API still answers with a 200, and the reason attached to those drops is `model_binding_mismatch`.